**My logs show our update to a Claude Managed Agents agent coming back as HTTP 409. I assumed that meant another request was locking the agent, so I retried the same body five times. Same result.**

That 409 reports a mismatch: the `version` in your UpdateAgent request (`POST /v1/agents/{agent_id}`) did not match the agent's version. By sending `version` (an integer >= 1) you asked for optimistic concurrency, a check that refuses the write when the version you name doesn't match. Resending the same body resends the same `version`.

Fetch the agent again with `GET /v1/agents/{agent_id}`, reapply your change, and send a `version` that matches. The field is optional, and omitting it skips the check and makes the update last-write-wins. Managed Agents is in beta, so raw HTTP calls need `anthropic-beta: managed-agents-2026-04-01`.